**`<session-id>` in the Claude Code `--cloud` follow-up command**

The `<session-id>` value tells the Claude Code CLI which running cloud session should receive a follow-up message:

```bash
claude -p "your message" --cloud <session-id>
```

It can be the bare ID, in either the `session_...` or the `cse_...` form, or the session's claude.ai/code URL. These forms apply to Anthropic-hosted sessions and to sessions on a self-hosted environment, which runs on your own infrastructure and is in public beta on Team and Enterprise plans.